# Worked example: from a decoded Entra token to an Anthropic federation rule

An engineer has attached a managed identity to an Azure resource and wants it to call the Claude API through Workload Identity Federation (WIF). Before writing the federation rule, which matches the token's claims, she requests a token from the platform's local endpoint and decodes its payload:

```json
{
  "iss": "https://login.microsoftonline.com/<TENANT_ID>/v2.0",
  "sub": "9f8e7d6c-1a2b-3c4d-5e6f-...",
  "aud": "<APP_ID>",
  "oid": "9f8e7d6c-1a2b-3c4d-5e6f-...",
  "tid": "<TENANT_ID>",
  "azp": "<IDENTITY_CLIENT_ID>",
  "ver": "2.0",
  "exp": 1775527120
}
```

She reads `ver` first. It says `2.0`, as expected when the audience app registration has `requestedAccessTokenVersion: 2`. Had it said `1.0`, which can happen with a reused registration, the claim names and values would differ and she would need to account for that before continuing.

Next comes `aud`. It holds the client ID of the app registration that represents the Claude API audience. The rule's `audience` field must always equal this GUID exactly.

To name the caller, she compares `oid` with the **Object (principal) ID** on the resource's **Identity** page (a user-assigned identity shows it on its own **Overview** page). The two agree, and `sub` repeats the same GUID. She wants to authorize this one identity, so she matches `oid`, which is the default choice.

The `azp` claim is the calling identity's client ID. Matching on it suits a case where every workload sharing one app registration should be authorized. Her caller is a managed identity, which has a service principal but no app registration, and its `azp` is unique to it, so the match would be equivalent to `oid`.

Finally she considers `tid`, the tenant ID. The issuer URL in `iss` already pins the tenant, so a `tid` match serves as defense in depth.